Three features of a pet-care app run on Claude: sorting messages into fixed categories, rewriting care instructions with a new prompt, and explaining vaccination schedules. The developer wants to know what to store next to each test input.

In an eval for a Claude app, that slot is the case's `expected` field, and its content differs by grader:

- **Programmatic check**, where code tests the output: `expected` holds the literal target, such as the category `grooming`.
- **Pairwise comparison**, where a judge model picks the better of two outputs: `expected` holds the baseline response, here the old prompt's instructions.
- **Pointwise rubric**, where a judge model scores a single output against criteria: `expected` might hold the per-case rubric text that the judge reads, such as the points this explanation must cover.

Sorting fits the first grader, the prompt rewrite fits the second, and the explanations, which have no baseline, fit the third.